Devon's team uses Claude Platform on AWS. He wants to check on a memory reorganization job, but the snippet he copied points at `api.anthropic.com` with an API key, and what he has are AWS credentials.

The job is a dream, an asynchronous job that reads a memory store and past sessions and writes a reorganized version of the store. On Claude Platform on AWS, Get a Dream uses a regional host and curl's `--aws-sigv4` signing:

```bash
curl https://aws-external-anthropic.$AWS_REGION.api.aws/v1/dreams/$DREAM_ID \
    -H 'anthropic-version: 2026-10-21' \
    -H 'anthropic-beta: dreaming-2026-04-21' \
    --aws-sigv4 "aws:amz:$AWS_REGION:aws-external-anthropic" \
    --user "$AWS_ACCESS_KEY_ID:$AWS_SECRET_ACCESS_KEY" \
    -H "x-amz-security-token: $AWS_SESSION_TOKEN" \
    -H "anthropic-workspace-id: $ANTHROPIC_AWS_WORKSPACE_ID"
```

The access key pair goes in `--user`, the session token in `x-amz-security-token`, and the workspace in `anthropic-workspace-id`. `DREAM_ID` is the `drm_...` ID. The Dreams API is in research preview, so its shapes may change without a deprecation period.